Renaming, trimming or rebuilding headers before verification is a step to skip when handling Claude Managed Agents webhooks. Anthropic does not put its signature in one `X-Webhook-Signature` header; each delivery carries a set of three, named `webhook-id`, `webhook-timestamp` and `webhook-signature`. A Python Flask handler forwards them unmodified by converting the whole collection with `dict(request.headers)` and supplying it as `headers=dict(request.headers)` to the beta method `client.beta.webhooks.unwrap()`.